Priya maintains internal tooling for a small game studio and has been asked to make Claude Code react automatically at certain moments, such as before a file is written or when a session begins. She would rather adapt something that already works than start from a blank file.

Anthropic's GitHub repository anthropics/claude-plugins-official has such a collection. Its plugin-dev plugin, the Plugin Development Toolkit, includes a hook-development skill covering event-driven automation, and that skill carries a reference file, `references/patterns.md`, titled "Common Hook Patterns". The file describes its contents as common, proven patterns for Claude Code hooks, meant as starting points for typical use cases.

Among the patterns are security validation, test enforcement, context loading, notification logging, MCP tool monitoring, build verification, permission confirmation and code quality checks. Each of these comes with a JSON configuration and a "Use for" note, so Priya can pick the closest one and adjust it.